`issue-poller.yml` is the cron workflow that starts builds in Anthropic's riv2025-long-horizon-coding-agent-demo repository, an autonomous coding agent built for the AWS re:Invent 2025 demo and now archived and no longer maintained. The workflow detects a GitHub issue that carries a 🚀 reaction. A second workflow, `agent-builder.yml`, handles the dispatch: it invokes AWS Bedrock AgentCore through the script `invoke_agent.py`. The JSON payload that it passes holds four values, which are the issue number, the title, the body and the session ID.